A two-person team sells a contract-summarizing app built on the Claude API. Their heaviest customer, a logistics firm, already has its own Claude Platform organization and asks whether its usage can go on its own Anthropic bill without handing over a secret key.

Linked billing covers this case. On November 17, 2026, Anthropic announced that linked billing is available in beta. It lets a product built on the Claude API bill a customer's usage to that customer's Claude Platform organization, with no API key to paste.

Two conditions apply. Both organizations, the app team's and the logistics firm's, must pay Anthropic directly, and the customer's admin must approve the link. If either condition is missing, the app can't bill the firm's usage to the firm's organization this way.